Every time Devon, a regional sales manager, switches from his spreadsheet to his slides, he has to explain the whole project again to whatever assistant he is using. He retypes the numbers, restates the conclusion, and sometimes gets a figure wrong along the way.

With Claude for Microsoft 365, the add-in that puts Claude inside Word, Excel, PowerPoint and Outlook, a single conversation can carry context across the apps. Devon can build his analysis with Claude in Excel and then hand it to PowerPoint to make the slide, without starting over. The same holds for other pairs of apps. When he has a memo in Word and needs to answer an email about it, he can have Claude use that memo as the source for the draft reply in Outlook.